An analytical chemist separates compounds on a column and wants the resulting peaks, along with the full trace, stored in a shared JSON format.

For chromatography, the ASM schema overview in Anthropic's instrument-data-to-allotrope skill, part of the bio-research plugin, points to `liquid-chromatography/REC/2023/09/liquid-chromatography.schema.json`. ASM, the Allotrope Simple Model, is a JSON-based standard for laboratory instrument data. The key fields of this schema are `retention-time`, given in minutes, plus `peak-area`, `peak-height`, `peak-width` and `chromatogram-data-cube`. A data cube is the ASM pattern for multi-dimensional array data. The chemist describes each peak with its retention time in minutes, its area, its height and its width, and uses `chromatogram-data-cube` for the array data of the chromatogram.